The termination-review skill in Anthropic's employment-legal plugin includes a warning to emit when it flags potential exempt misclassification. According to that warning, a misclassified employee who is terminated has a ready-made FLSA (Fair Labor Standards Act) and state-wage claim, with liquidated damages, attorneys' fees and, in California, PAGA (Private Attorneys General Act) exposure. The separation agreement may not be able to release that exposure cleanly. The warning also calls a terminated plaintiff with unpaid-overtime exposure the most litigated wage-and-hour fact pattern in the states with high exempt salary thresholds.